Working with Bitly QR Codes from Claude relies on five named tools. One name starts with create (`create_qr_code`), one starts with update (`update_qr_code`), and three start with get (`get_qr_code`, `get_qr_code_image` and `get_group_qr_codes`). Together they make up the QR Code portion of the Bitly plugin, an offering in the Claude marketplace that also covers short links and link analytics.